The AWS request ID and the Anthropic request ID both arrive in the headers of each Claude Platform on AWS response.

| Header | Rank | Use it for |
| --- | --- | --- |
| `x-amzn-requestid` | Primary, indexed in AWS CloudTrail | AWS tooling and AWS support |
| `request-id` | Secondary | Anthropic support |

Pick the ID according to the tooling or support team that will look at the request.